Passing once doesn't end the testing of a Keycloak realm used by a self-hosted Claude Managed Agents deployment. If roles were edited, the role removal test runs again. If an upgrade of any kind took place, the tests are rerun at a time when no agent is working. If one test failed, rerunning only that test is not enough: the administrator repairs the check and then goes through the whole set. These are the three occasions for repeating the grant tests.